A Python batch script calling the Claude API might hit its own rate limit (HTTP 429) or find the API temporarily overloaded (HTTP 529), and want separate handling for each without checking numbers. One `except` clause with an `if`/`elif` on the error type string does it. A 429 can also come from a monthly spend cap, which is not retryable. The Python SDK class to catch is `anthropic.APIStatusError`, and the property to test is `type`:

```python
try:
    msg = client.messages.create(...)
except anthropic.APIStatusError as e:
    if e.type == "rate_limit_error":
        ...  # rate-limit path
    elif e.type == "overloaded_error":
        ...  # overload path
```